A fundraiser at a nonprofit has an address for a potential corporate donor, copied from a business card he received a while ago. He is about to send a carefully written request and does not want it to bounce.

The RocketReach connector for Claude can check whether an email address is verified and can receive mail. Its tool list includes one named `email_verify`. With RocketReach added from the Claude marketplace, he can give the address in the conversation and ask for the check before sending anything. If the old address does not hold up, the same connector can also be used to find the right person at a company and get that person's email address and phone number, so he has a way to look for a current contact.